Three outcomes can follow a turn in an automated Claude tool loop: the assistant message and tool results get added and the loop goes on, the loop ends, or nothing gets added and your own version of the conversation is used as it stands. In the beta tool runner of the Claude SDKs, the first two happen when your loop body leaves message history alone, depending on whether Claude called a tool. The third happens when your loop body edited that history.